**Q: My tool loop for the Claude API keeps going until it sees `"end_turn"`. That's the only way a conversation with tools finishes, isn't it?**

`"end_turn"` is one exit among several. The loop for client tools, the ones your application runs, should continue only while `stop_reason == "tool_use"`. It exits on any other stop reason, such as `"end_turn"`, `"max_tokens"`, `"stop_sequence"`, or `"refusal"`.

Leaving the loop also doesn't guarantee a finished answer. At that point, Claude has either produced its final answer or stopped for another reason that your application should handle. Change your loop condition to test for `"tool_use"`, then check the `stop_reason` after the loop ends, so that values like `"max_tokens"` and `"refusal"` get their own handling.